**Q: In Anthropic's small-business plugin, how does an owner change the format reports come in? Permanently or just once?**

Both are covered. The `smb-onboard` setup skill captures an `Output preference` line in the `## Business context` block, the business's stored profile, and that line overrides the default format. It takes six values: `visual artifacts`, `docx`, `md`, `notion`, `canva` and `best for skill`. The first, the house-style HTML page, is the default and also applies when the line is absent.

For a single exception, the owner just asks. A one-off request such as "give me this as a Word doc" always wins over the stored preference, but for that run only.